**Stopping old sessions from splitting the editor**

Lucia, a technical writer, arranges VS Code in two editor groups, the panes that hold tabs: drafts on the left and previews on the right. Each time she opens an earlier conversation from the session list of the Claude Code VS Code extension, a new group appears. She drags the tab back and closes the extra pane by hand.

A setting handles this. Version 2.1.335 (December 3, 2026) of the extension added:

```
claudeCode.openSessionsInActiveGroup
```

It opens sessions from the session list in the active editor group instead of a new one. Lucia finds the setting by that name in VS Code and turns it on. From then on she clicks into the group where she wants the conversation, so that it is the active one, and picks the session from the list.